**Q: We already have CI, testers and production monitoring. Why would Claude need to check its own code as well?**

All three of those signals arrive late. CI reports minutes after the code is written, a tester reports days later, and production reports weeks later. When an agent is producing the code, a late signal means a person has to check everything it outputs, and that person becomes the bottleneck.

The feedback loop in Claude Academy's AI-native SDLC playbook moves the signal into the session. Claude runs the tests, runs the build, or takes the screenshot before anyone sees the work, and it iterates until the check passes. The change that reaches the engineer has therefore already passed that check.